`anthropic._types` is where 0.x code may import `AsyncTransport` and `ProxiesDict`, two of the exports that the `anthropic` Python SDK renamed or removed in 1.x. `ProxiesTypes` and `Transport`, imported from `anthropic`, are on the same list, as are `BetaBase64PDFBlockParam` and `READ_MAX_BYTES`. Imports like these need attention during the upgrade:

```python
from anthropic import ProxiesTypes, Transport
from anthropic._types import AsyncTransport, ProxiesDict
```